Claude Managed Agents keeps compaction (beta) switched on at all times. Compaction replaces older content with a concise summary, and in Managed Agents it is applied to the session's conversation history so that the history fits the context window. Developers have no opt-in step to perform. The Claude Messages API works differently: a request there must include a `compact_20260112` edit before any threshold compaction happens.